An `ignoreViolations` command pattern in the Anthropic Sandbox Runtime may silence more violations after an upgrade, but it will not silence fewer. The reason concerns invocations wrapped with no `commandId`: the text these patterns see, which is also what a violation reports as `command`, used to be the first 100 characters and is now the complete command. Truncation to 100 characters remains for the attribution key alone, the value used to store and look up violations. This behaviour holds as of v0.0.76.